Dana wrote a warning rule by hand and saved it in the root of her project as `my-rule.md`. When she asks for the list of her rules, it doesn't appear, and she wants to know where such a file belongs.

Rules for the hookify plugin, from Anthropic's claude-plugins-official repository, live in the project's `.claude` directory and follow a fixed naming pattern. The `/hookify:list` command finds them by running the Glob tool, which matches file paths, with this pattern:

```
pattern: ".claude/hookify.*.local.md"
```

A matching file sits in `.claude`, starts with `hookify.` and ends with `.local.md`. Dana's file meets none of those conditions. Moving and renaming it to `.claude/hookify.my-rule.local.md` makes it match the pattern that the command searches for.